A shared PHP library at a board-game publisher handles all streaming from Claude for rule explanations. One team now needs to send its requests through the SDK's beta surface, `->beta->messages`, and asks the library's owner what must differ from the standard path.

Two things change in the Anthropic PHP SDK. The first is the factory for `MessageAccumulator`, the class that assembles stream events into a finished message:

```php
$accumulator = MessageAccumulator::forMessages();      // ->messages
$accumulator = MessageAccumulator::forBetaMessages();  // ->beta->messages
```

The second is the set of classes that events and deltas belong to. Standard streams use classes such as `Anthropic\Messages\RawContentBlockDeltaEvent` and `Anthropic\Messages\TextDelta`. Beta streams use the `Beta`-prefixed classes in the `Anthropic\Beta\Messages` namespace, so the library's `use` statements and `instanceof` tests for that path must name those.